A freelance travel writer named Tomás publishes long essays on his own blog and would prefer that Anthropic not use his new pieces to train its AI models. He isn't sure which of Anthropic's robots is responsible for that.

The one to address is ClaudeBot. It collects web content that could potentially contribute to training Anthropic's generative AI models, with the aim of enhancing their utility and safety. Restricting ClaudeBot signals that the site's future materials should be excluded from Anthropic's AI model training datasets; the signal concerns material going forward. Tomás sets the restriction in robots.txt, the file in his site's top-level directory that holds crawling directives:

```
User-agent: ClaudeBot
Disallow: /
```

If his photo gallery lives on a separate subdomain, it needs the same rule in its own robots.txt.